**Q: I've been hunting for something like an on/off compaction property on `MessageCreateParams` in the Anthropic C# SDK and coming up empty. Where does that setting actually go?**

It goes in a list of edits. The beta `MessageCreateParams` (from `Anthropic.Models.Beta.Messages`) has a `ContextManagement` property, and both context editing and compaction are configured there. That property takes a `BetaContextManagementConfig`, whose `Edits` list names the edits to apply. Compaction is the entry `new BetaCompact20260112Edit()`, and it travels with the beta flag `compact-2026-01-12`:

```csharp
var betaParams = new MessageCreateParams
{
    Model = "claude-opus-5-6",
    MaxTokens = 16000,
    Betas = ["compact-2026-01-12"],
    ContextManagement = new BetaContextManagementConfig
    {
        Edits = [new BetaCompact20260112Edit()],
    },
    Messages = messages,
};
```

Send these parameters with `client.Beta.Messages.Create(betaParams)`, since the feature is in beta.